Opening an inbound port is the plan that an aquarium-supply wholesaler's developer sketched for letting Claude call a stock-lookup tool server. The network admin rejected it and asked for something that connects outward only.

MCP tunnels on Claude Platform match that request. Their architecture supplies three defaults: outbound-only connectivity, end-to-end encryption and IP validation. The feature is in research preview, so the developer must first request access at claude.com/form/mcp-tunnels.

Those defaults don't settle everything. How the tunnel stack is configured and operated also determines its overall security, and that part belongs to the wholesaler. Recommended measures include requiring OAuth on every MCP server, restricting `upstream.allowed_ips` to the smallest CIDR ranges that cover the servers, enabling SSO for the organization, rotating the server certificate and tunnel token on a schedule, pinning images by SHA-256 digest and monitoring logs.